# Does a cloud task upload your whole folder?

Suppose a folder you've connected on your laptop holds dozens of documents, and a Claude task running in the cloud needs one spreadsheet from it. Claude retrieves a copy of that spreadsheet alone, while the folder remains where it is. The retrieval goes through the Claude Desktop app and works only while the app is open and only for connected folders. This copying of just the needed file is how Cowork brings local files to the cloud.